**We'd like to hook the Python orchestration mode example for the Claude API into CI so it reviews every pull request. Any blockers?**

There is one you should fix first: add sandboxing. Orchestration mode is a session-level switch that has the model fan substantive work out to parallel subagents, and the example that demonstrates it is deliberately small and meant for local experimentation. Its bash tool takes commands written by the model and runs them directly on the host machine with no sandbox. A CI job goes beyond local experimentation, so the code needs sandboxing before you adapt it for that use. Until then, run it only in a directory and environment you are comfortable exposing.